A platform engineer at a buyout fund gets two requests. An associate wants to start an investment committee memo on demand, and the operations lead wants a reconciliation workflow that runs without a desktop interface. Where in anthropics/financial-services should the engineer look?

The first request is answered by commands, which are slash actions a user triggers explicitly. Examples are `/comps`, `/earnings` and `/ic-memo`. Unlike skills, which Claude draws on automatically when relevant, a command runs when someone invokes it.

The second request is answered by managed-agent wrappers. Each is made of an `agent.yaml`, depth-1 subagents and steering examples for headless deployment.

```
plugins/vertical-plugins/<vertical>/commands/   # slash commands
managed-agent-cookbooks/<slug>/                 # managed-agent wrappers
```

The associate's `/ic-memo` belongs to a vertical plugin's `commands/` folder, while the headless setup sits under `managed-agent-cookbooks/`, which has one directory per agent.